Linting and formatting the Anthropic SDK for Java each take one command in the anthropics/anthropic-sdk-java repository. To lint, a contributor runs:

```sh
$ ./scripts/lint
```

To format, the command is:

```sh
$ ./scripts/format
```

Three tools cover this work in the repository. Static analysis is done with detekt, Java formatting with palantir-java-format, and Kotlin formatting with ktfmt.